**Retrieve a Message Batch is idempotent**

The Claude API endpoint Retrieve a Message Batch (`GET /v1/messages/batches/{message_batch_id}`, in the beta reference) is idempotent, meaning that repeating the call has the same effect as making it once. Because of this property, a client can use it for polling: calling it again and again with the same batch ID to learn whether the Message Batch has completed.